**The creation template for MCP interest groups**

The creation template in the `#wg-ig-group-creation` channel is the starting point for a new interest group in the Model Context Protocol (MCP) project. The channel is on the MCP Discord at discord.gg/modelcontextprotocol. After the template is filled out, a Core Maintainer reviews the proposal. The interest group and its Facilitators, the people who lead it, need the same sponsorship that a working group needs.